**What's the import line for the MCP Apps server helpers, and do they replace the regular MCP SDK?**

In a JavaScript server, add this under your existing MCP SDK imports:

```js
import { registerAppTool, registerAppResource, RESOURCE_MIME_TYPE } from '@modelcontextprotocol/ext-apps/server';
```

The helpers don't replace the MCP SDK. `registerAppTool` and `registerAppResource` wrap the SDK's own `registerTool` and `registerResource` and fill in the UI metadata for you, so you keep your `McpServer` from `@modelcontextprotocol/sdk` and pass it in, as in `registerAppTool(server, ...)`. That metadata supports an MCP App, the interactive UI your server renders inside a Claude conversation. `RESOURCE_MIME_TYPE` is the constant for the MIME type the UI resource must have. Note the `/server` suffix on the import path.